**Q: My Claude agent sometimes runs tool after tool for ages without saying anything, and my users sit there wondering if it froze. Should I nag it for a status line after every tool call?**

No, nudge it only once it has actually gone quiet. On the Claude API, the pattern is to have your loop count the tool-calling steps that showed the user nothing. After several such steps in a row, append a turn-scoped system message asking Claude for an update. That is a `system` message with `"clear_at": "next_user_message"`, whose instruction lasts until the next user message. Because the reminder depends on the count, it arrives only when a person has been left waiting. The pattern relies on beta features, including thinking progress updates under the header `thinking-display-updates-2026-08-18`.